A bulk import of 47 companies and 39 contacts into a live CRM means hours of cleanup if the business owner did not want it, with no reachable undo button to reverse it. That example explains why prospect records should be written only after the owner says yes. Before the write, Claude spells out precisely which records it will create, which tag they will carry, and that existing records stay unchanged. The approval requirement is set by the lead-finder skill, which builds prospect lists in Anthropic's Small Business plugin.